`file.upload` is the OpenTelemetry span that Claude for M365 produces for each file a user attaches, under Claude Enterprise and direct-provider sign-in alike, whenever your collector receives spans. It arrives as a separate root span with a trace ID of its own, so match it to a turn using `session.id` and the timestamp. The span carries `session.id`, plus `user.email` when the user has a Claude account or Claude for Government sign-in.